**What kinds of usage limits do Claude plans actually have?**

*I thought there was just one cap that resets every few hours. Is that right?*

There is more than one. A Claude plan has a weekly usage limit, and it also has a session limit that covers a five-hour window. Verified Ultra accounts are the exception: they don't have the five-hour session limit, although the weekly limit still applies to them. On top of those, some plans carry a further weekly limit specific to Fable. Depending on your plan, then, you could run into the five-hour session limit, the general weekly limit, or the Fable weekly limit.